Two repairs are open to a Claude Platform admin or owner, or a Claude Enterprise owner or primary owner, whose address the IP allowlist (beta) rejects: allow that address, or disable the allowlist. Neither is reachable from the blocked address unless the checkbox granting settings-page access from any IP address is selected. If it is, open the Claude Console or Claude in a browser and click **Open IP allowlist**, or visit the settings page. Click **Add it** for your current address, or turn the allowlist off, then **Save** and confirm. Allow up to 15 minutes for access to come back.